Running a `!` command, pointing at a file with `@`, and having `${CLAUDE_SESSION_ID}` or `${CLAUDE_PROJECT_DIR}` substituted are features of local skills in Claude Code. None of them works when the skill's content is served by a server. A skill that depends on any of the three therefore can't be delivered with that behavior as an MCP skill, the kind an MCP server provides in v2.1.331 or later (v2.1.347 for claude.ai connectors).